**Got a Security posture activity from the Compliance API with an `actor.service` value and no person attached. Where does the service name go in OCSF?**

When `actor.type` is `system_actor`, map `actor.service` to `actor.app_name` in the Open Cybersecurity Schema Framework (OCSF) event. That rule covers `system_actor` only, so a `user_actor` activity does not get `actor.app_name` from this mapping. Copy the actor type itself to `unmapped.actor.type`.

Watch the schema version. Anthropic's mapping is based on OCSF 1.6.0, where `actor.app_name` is the attribute to use. OCSF 1.9.0 deprecates `actor.app_name` in favor of `actor.application`, so recheck this attribute if you validate against that release.